A game developer on Windows has two puzzles with Claude Code. Environment variables that she prepares in a file for each session never take effect, and a rule she wrote for a folder on her drive behaves inconsistently depending on whether the drive letter is uppercase.

Claude Code 2.1.111 fixed three Windows behaviors that explain this. First, `CLAUDE_ENV_FILE` and SessionStart hook environment files now apply. Before that release they were a no-op on Windows, meaning they did nothing.

Second, permission rules with drive-letter paths became correctly root-anchored. Third, paths that differ only by the case of the drive letter are recognized as the same path. The remedy for her is to run 2.1.111 or a later version.